**Adopting access that already exists**

Months ago, someone at Fatima's analytics firm gave an automated account access to an Anthropic workspace without using Terraform. She is now moving the setup into code and wants Terraform to take over that existing membership.

The `anthropic_workspace_service_account` resource in the Anthropic Terraform provider (public beta) supports import. The import ID is made of two parts, the workspace ID first and the service account ID second, separated by a slash. The `terraform import` command can be used like this:

```shell
terraform import anthropic_workspace_service_account.example_workspace_service_account '<workspace_id>/<service_account_id>'
```

Fatima substitutes her real IDs for `<workspace_id>` and `<service_account_id>`, keeping that order, and uses the name of her own resource in place of `example_workspace_service_account`. The two parts match the resource's required `workspace_id` and `service_account_id` arguments, which together say which service account belongs to which workspace.